# Task budget support, model by model

Task budgets give a Claude model an advisory token total for an agentic loop. They are a beta feature of the Messages API, and the fifteen supporting models fall into four groups according to how many platforms list them. In the table, "Google Cloud" covers Claude Models on Google Cloud in both Anthropic managed and Google managed forms.

| Models | Claude API | Claude Platform on AWS | Google Cloud; Microsoft Foundry (hosted on Anthropic) | Microsoft Foundry (hosted on Azure) |
| --- | --- | --- | --- | --- |
| Claude Opus 5.5, Opus 5, Opus 4.8, Sonnet 5.6, Sonnet 5.5, Haiku 5.5 | Beta | Beta | Beta | Beta |
| Claude Opus 5.6, Opus 4.7, Fable 5.2, Fable 5.1, Fable 5 | Beta | Beta | Beta | Not listed |
| Claude Mythos 5.2, Mythos 5.1, Mythos 5 | Beta | Not listed | Beta | Not listed |
| Claude Mythos Preview | Beta | Not listed | Not listed | Not listed |

Reading down the columns gives each platform's total. All fifteen models are covered on the Claude API. Google Cloud and Anthropic-hosted Foundry cover fourteen, lacking only Claude Mythos Preview. AWS covers eleven because the entire Mythos family is absent. Azure-hosted Foundry covers the six in the top row and nothing else.

Version order does not predict support. Azure-hosted Foundry lists Claude Opus 4.8 and Claude Opus 5.5 but neither Claude Opus 4.7 nor Claude Opus 5.6. The hosting arrangement matters as well: Claude Fable 5.2 supports task budgets on Foundry hosted on Anthropic, yet it is not listed for Foundry hosted on Azure.